**Worked example: from first connection to a drafted NDA with AI Lawyer**

This hypothetical session follows one user through the AI Lawyer plugin, which the Claude marketplace lists for legal research, contract analysis, agreement drafting and workspace management. Each request is matched to the skill, or task-specific part of the plugin, whose description covers it.

*Step 1: connecting.* The user adds the plugin from claude.com/marketplace/plugins/ai-lawyer. Its connector, called AI Lawyer, connects to mcp.ailawyer.pro.

*Step 2: orientation.* The first message is "What can AI Lawyer do, and how do I start?" Both questions fall under get-started, the skill for setting up and trying AI Lawyer once it is connected. The same skill is the intended one if a tool replies that the account has no active plan.

*Step 3: drafting.* Next the user asks for an NDA. Writing an agreement, contract, NDA, lease or similar document is the work of document-drafting. When the user later asks to change one clause in the drafted agreement, the request stays with that skill, since it covers revision as well as drafting. Exporting the finished agreement is also part of it.

*Step 4: filing.* With a draft and a chat now in hand, the user wants them kept together. The case-organization skill organizes work in AI Lawyer into cases. It creates a case for the matter, moves the chat and the document into it, and sets standing instructions. If the user later asks what is in the case, the skill reports what the case holds.